**Group direct messages and unmanaged configuration in Claude Tag removals**

Trying to remove a group direct message from Claude Tag through the Claude API ends in status 400. The same status comes back for a Slack channel holding configuration that lies outside what this API manages. Both responses come from the beta organization endpoint at `DELETE /v1/organizations/claude_tag/slack_channels/{id}`, whose name is Remove Slack Channel.